**`environment_id` requirements for `s3_mount` skills**

`environment_id`, on a Claude Managed Agents session on Amazon Bedrock (beta), has to meet two conditions when the agent has an `s3_mount` skill entry, which mounts an S3 folder of skills into the sandbox. It must name an AgentCore Runtime on platform version V2, or an endpoint of one. That runtime's image must also be able to mount S3 folders. Otherwise the create-session request fails with a 400 error, or every start of the sandbox fails with `s3_mount_error`.